**Q: I'd like one shared "target exists" helper for making and moving memory files. Are the rules the same for both?**

They differ, so give the helper a per-command policy. With the Claude API memory tool (`memory_20250818`), your application's handler has a choice for `create` and none for `rename`.

For `create`, the reference behavior is to return `"Error: File {path} already exists"`, yet overwriting the file is an equally valid implementation. Plan for the case either way: the tool description tells Claude that `create` "creates or overwrites" a file, so calls on existing paths will arrive.

For `rename`, never replace what is at `new_path`. Leave the destination intact and return `"Error: The destination {new_path} already exists"`.

Send either error as the tool result's `content`, with `is_error` set to `true`.